A release engineer spreads a deployment over several slash commands in Claude Code, and each command needs to know where the previous one left off. Where should that progress be written down?

Anthropic's plugin-dev plugin, in the claude-plugins-official repository, answers this in the advanced-workflows reference of its command-development skill. It recommends a plugin-specific `.local.md` file, for example `.claude/plugin-name-workflow.local.md`. The file opens with YAML frontmatter, a block of key-value fields between `---` lines:

```markdown
---
workflow: deployment
stage: testing
started: 2025-01-15T10:30:00Z
environment: staging
branch: feature/new-api
commit: abc123def
tests_passed: false
build_complete: false
---
```

Below the frontmatter comes a Markdown body. In the template it names the current stage (Testing), lists completed steps such as Validation and Branch check, and lists pending steps: Build, Deploy and Smoke tests. The fields give later commands something to parse when they pick up the workflow.